A vendor's question that arrived an hour ago ranks below an older email about a license that lapses on Friday. The reason is that the cost of missing an item for 24 hours, rather than how recently it came in, sets its place on the owner's list. Claude is instructed to rank by consequence in this way within "Needs you," the bucket of emails requiring the owner's personal action, by the inbox-manager skill of Anthropic's Small Business plugin.